**How to tell that a Docker Compose tunnel change worked**

Three strings decide whether recreated containers of a Claude Enterprise MCP tunnel on Docker Compose came up correctly. Two must be present and one must be absent. Look for `mcp-proxy listening` in the proxy's log, which the recreate command prints at its end. Then run `docker compose logs tunnel-client`, where `relay authenticated` has to appear and `at capacity` must not. A missing `relay authenticated` line or an `at capacity` line sends you to the list of tunnel client errors.